**"request blocked" errors in Claude Tag's federated agent access**

An error message that begins "request blocked" arrives with HTTP 403 when Claude tries to use a federated connection in Claude Tag. It means the request was refused on purpose. Sending it again won't change the outcome, so read the rest of the one-line reason to find the cause. A 503 from federated agent access is different, because that status is temporary.